If sessions would ignore some or all of the file passed with `--settings`, Claude Code declines to start Remote Control and prints `Remote Control did not start, because sessions would skip part or all of the --settings file`. Changes to the settings file after startup cause a different failure: a session can be refused with `The settings file <file> has changed since Remote Control started, so this session did not start`.